**When to subscribe to video in a Zoom Video SDK Windows app**

Video subscription timing was an area where every Windows sample passed the Zoom plugin's review of the Zoom Video SDK, with the result marked "Pattern followed correctly." The rule that they followed, also listed in the guide's production checklist, is to hold off on subscribing to video until the SDK has delivered the `onUserJoin` callback or the `onUserVideoStatusChanged` callback.